**Do I have to go through submission again every time I change my directory listing?**

*My connector finally got listed in the Claude directory last week. I already have a few tool tweaks queued up, and I dread filling out the whole submission again. Is that really how updates work?*

No. You don't resubmit to Anthropic to change the tools of a listed MCP server, and the same goes for the files of a listed plugin. After a connector or plugin is published in the Claude directory, the developer who owns the listing maintains it in the developer portal where it was first submitted, at claude.ai/directory/manage. Tool changes go out when you deploy them to your server, and plugin file changes go out when you push to the branch or tag the directory tracks.